Transcripts mirrored to S3 by the Claude Agent SDK for Python's reference session store are never removed automatically. The CLI's `cleanupPeriodDays` setting is an independent sweep of the local-disk transcripts under `CLAUDE_CONFIG_DIR`. For expiry in the bucket, set an S3 lifecycle policy on the bucket/prefix. For removing one session on demand, the adapter implements `delete()`, which clears every part file of that session and runs only when you call the SDK's `delete_session_via_store()`.